Every quarter, a business development analyst at a biotech startup rebuilds a slide on what a large rival is testing in cancer, stitching it together from press clippings.

For that work, the ClinicalTrials.gov connector for Claude offers `search_by_sponsor`. The tool finds all trials in the NIH/NLM registry funded by a specific company or institution, such as "Pfizer", "NIH" or "Mayo Clinic", and it can filter by condition and by phase. It serves pharmaceutical pipeline analysis, competitive intelligence and drug development tracking.

Once the connector is connected in Claude, the analyst names the sponsor and the filters in one prompt: "What Phase 3 oncology trials is Pfizer currently running? Show their cancer pipeline". Swapping in a different company, condition or phase gives him the same view of another rival.